Schema compilation is a step that the Claude API performs on a JSON output schema in a structured outputs request. While it compiles the schema, the API can return a 429 or 529 error, and this happens before Claude runs. The remedy for either status is to retry later. A schema that the API rejects for unsupported features is a different case: it produces a 400 error, and the schema has to be edited.